`CLAUDE_CODE_PERFORCE_MODE`, set to `1`, enables Perforce-aware write protection in Claude Code. The Edit, Write and NotebookEdit tools then fail with a `p4 edit <file>` hint if the target file lacks the owner-write bit. Perforce clears that bit on synced files until `p4 edit` opens them, so the check prevents Claude Code from bypassing Perforce change tracking.

```bash
export CLAUDE_CODE_PERFORCE_MODE=1
claude
```